**We export OpenTelemetry data from Claude Code. Does that rule out Code Mode?**

It depends on what you export. Code Mode is the Claude Code feature in which scripts make tool calls. Claude Code 2.1.329 (November 19, 2026) added support for turning it on while OpenTelemetry events and metrics are enabled, and each tool call the code makes sends its events. Tracing is the exception: it still keeps Code Mode off.

The same release changed Code Mode to also start when telemetry, nonessential traffic or feature flags are turned off. Switching those off therefore doesn't keep Code Mode from starting. An administrator who wants it disabled can keep it off in managed settings.